**Q: jq chokes on the session JSON I get back from Claude Managed Agents. What's wrong, and what should I parse it with?**

A: Session payloads embed the agent's `system` prompt with literal newlines and control characters, and jq rejects those. The API reference in Anthropic's launch-your-agent skill therefore says to parse responses with Python, using a JSON decoder with strict mode turned off. For readable errors it adds `-o /tmp/resp.json -w '%{http_code}\n'` to the curl call, which saves the body to a file and prints the HTTP status. This one-liner then reads that file and prints the id:

```bash
python3 -c "import json,sys; d=json.JSONDecoder(strict=False).decode(open('/tmp/resp.json').read()); print(d['id'])"
```